The workspace limit on Claude Platform is 1,000 workspaces per organization by default. Archived workspaces are excluded from the count, and so is the default workspace. An attempt to create another workspace once the organization has reached the limit fails with a `400` error whose message is `Workspace limit reached`. Organizations that need a higher number should contact their account team.